**Q: I've been putting off reinstalling the Claude Office add-in because I figured uninstalling wipes everyone's conversations. That's how it works, isn't it?**

No. Storage belongs to the origin (`scheme://host:port`) of the URL that the manifest points to, so history stays in place with nothing to do when you:

- replace the manifest with a new one
- delete the manifest, or uninstall and reinstall
- move between a sideloaded manifest and the store listing
- bump the version, or use a fresh `<Id>` to dodge the Admin Center cache

The `claude-for-msft-365-install` plugin compares deleting a manifest to deleting a bookmark, which leaves the site's cookies alone. The condition is that the origin and the browser profile holding the data both stay the same.